**Q: Am I right that Claude Tag can notice when two separate Slack threads are really about the same bug?**

Yes. As Anthropic described it on August 13, 2026, conversations in Claude Tag (the product that places Claude in a Slack channel) aren't walled off from each other. That has two practical effects. When someone posts an update, it lands in the right workstream. In Anthropic's example, an engineer named Devon posts an update on a bug and it goes to the work it belongs with. And when two investigations turn out to be the same bug, Claude makes that connection between them.